A support-desk administrator named Olu is looking for an old ticket-triage agent so that he can reuse its system prompt. A teammate archived it months ago, and it never shows up when he asks the Claude API for the team's agents.

This is the default behavior of List Agents (`GET /v1/agents`) in the Claude API's Managed Agents beta: archived agents are left out. The optional boolean query parameter `include_archived` defaults to false, so Olu has to set it to true for archived agents to appear in the results.

```bash
curl 'https://api.anthropic.com/v1/agents?include_archived=true' \
    -H 'anthropic-version: 2026-10-21' \
    -H 'anthropic-beta: managed-agents-2026-04-01' \
    -H "Authorization: Bearer $ANTHROPIC_API_KEY"
```

With that parameter in the request, the results include archived agents. Without it, or with it set to false, they stay hidden.